Per-session containers, meaning a container that you launch yourself for every session of self-hosted Claude Managed Agents, receive files through a mount. Stage the session's files in a directory, then mount that directory as the working directory, where the agent keeps its files. Output is collected once the container has exited.